On a laptop with no monitoring tools installed, a contractor is debugging a Ruby service that has Claude turn construction-site notes into daily reports. She just wants tracing output to scroll by in her terminal.

OpenTelemetry's console exporter does this for Anthropic Ruby SDK spans, the records of traced calls. Two objects are involved. `OpenTelemetry::SDK::Trace::Export::ConsoleSpanExporter.new` is the exporter, and it gets wrapped in `OpenTelemetry::SDK::Trace::Export::SimpleSpanProcessor.new(...)`. The processor is what she passes to `config.add_span_processor` inside `OpenTelemetry::SDK.configure`.

```ruby
require "anthropic"
require "opentelemetry/sdk"

exporter = OpenTelemetry::SDK::Trace::Export::ConsoleSpanExporter.new
processor = OpenTelemetry::SDK::Trace::Export::SimpleSpanProcessor.new(exporter)

OpenTelemetry::SDK.configure do |config|
  config.add_span_processor(processor)
end

client = Anthropic::Client.new
```

Each span is then printed to the console. She runs this setup ahead of the first report request, because the tracer provider has to be registered before the first call that should be traced.